**Decision guide: which account and which login for the Claude Console?**

**Which account do you need?** To use Claude at claude.ai, you need a Claude account. To access the Workbench and the Claude API, you need a Console account. You can have both and can use the same email address for them, but they remain separate accounts.

**Which login option fits?** The Claude Console offers two choices for getting into a Console account:

- Choose "Continue with Google" if you want to use your Google account credentials.
- Choose "Continue with email" if you prefer to log in with your email address and an emailed link.

**Has your organization configured single sign-on?** If it has set up single sign-on (SSO) for the Console and you are a member, your login attempt redirects you to the organization's SSO provider.

**Is your address a business, government, or .edu address?** This matters for the email option. If the login email doesn't reach you, you may need to contact your IT department so that it can adjust email security settings.

**Did you pick Google earlier and change your mind?** That choice can be undone. To unlink the Google account and use only the emailed login link from then on, locate "Claude by Anthropic" in the list and click on it, click "See details," and then click "Stop using Sign in with Google."